A platform administrator, Greta, onboarded a new group of engineers to Claude Code last week. Now several of them report a quota problem, and one suggests writing to Anthropic to have the limit raised.

Her company uses Claude Models on Google Cloud (Google managed), in which Google operates the Claude models as part of Agent Platform, formerly Vertex AI. For a quota issue in Claude Code on this service, the place to go is the Google Cloud Console. There Greta can check the current quotas or request a quota increase.

If an engineer's symptom is specifically a 429 error on a regional endpoint, Claude Code has a different fix. The engineer makes sure that the primary model and the small, fast model are supported in that region, and considers switching to the region `global` for better availability.